**Q: We allowed our app's organization on the self-hosted Agent Proxy, so its own API key should be able to do everything from a Claude Code session now, right? I still get a 400 starting with "Requests sent from a sandbox with restricted network access".**

No, allowing the organization doesn't cover every feature. Behind the self-hosted Agent Proxy, a 400 whose message starts with `Requests sent from a sandbox with restricted network access` can come from a program in the session that calls the Claude API with its own API key and uses web fetch, URL sources, or MCP servers. Allowing the key's organization doesn't allow those three features. If your app uses any of them, run it outside the session.